`client.Messages.NewStreaming()` is the recommended way to avoid the Anthropic Go SDK error `streaming is required for operations that may take longer than 10 minutes`, which the SDK returns when its estimate for a non-streaming Messages request exceeds 10 minutes. The alternative is `option.WithRequestTimeout()`, passed directly to the client or the request. Any non-zero value prevents the error, so pick one long enough for the response. An idle connection can still drop with that approach. A timeout on the context doesn't prevent the error.